An engineer at a travel-booking service keeps a shared note where admins are supposed to write down when they loosen or tighten what API keys may do in the company's Claude Console organization. People forget, and the note no longer matches reality.

Claude Platform already records this change. The setting is **Allow API keys to perform sensitive actions**, found on the Console's Security page. It lets API keys send Admin API requests that can change access, weaken protections, or move data, which they can't do by default.

The Compliance API's Activity Feed records a change to the setting in `claude_organization_settings_updated`, as an `api_key_sensitive_actions_enabled` update. To follow changes, the engineer looks through the feed for those two identifiers:

```text
claude_organization_settings_updated
api_key_sensitive_actions_enabled
```

The first covers the organization settings update, and the second marks it as a change to this particular setting.